**Briefing: the Senior Digital Skills Class plugin**

Senior Digital Skills Class is a plugin in the Claude marketplace, the catalog on claude.com where add-ons for Claude are listed. It is credited to Lex from SigmaStudioz, and its page carries an "Add to Claude" link. The stated purpose is to "plan, fund, run and measure a hands-on digital-skills class for older adults."

*What the class teaches.* The listing names eight topics:

1. Phone basics
2. QR menus
3. Parking and transit apps
4. Wallet passes
5. Store app deals
6. Video calls
7. Photos
8. Scam safety

Most of these are everyday tasks done on a phone, such as opening a menu from a QR code or using an app for parking or transit. Scam safety closes the list.

*What supports the organizer.* Beyond the teaching topics, the listing says the plugin comes with four further items: learner-safety boundaries, honest funding leads, a cost sheet and pre/post outcomes. The phrase "pre/post" refers to before and after. Two of the four items concern money, namely the funding leads and the cost sheet. One concerns the safety of the learners, and one concerns results.

*Whose description this is.* The topics and the supporting items are claims made in the plugin's own marketplace listing, and the word "honest" in "honest funding leads" is the listing's wording.